**My coordinator got an extra tool from `agent_with_overrides`, but the reviewer agent in its roster doesn't have it. Did I miss a flag?**

This is how overrides are scoped in a multiagent Claude Managed Agents session. The session's overrides reach the coordinator and any roster entries of the form `{type: "self"}`, which are copies of the coordinator. A roster agent referenced by ID, like your reviewer, always runs with its own as-created configuration.

The same scoping holds for every overridable field: `model`, `system`, `tools`, `mcp_servers` and `skills`. For the reviewer to have that tool, the tool must be part of the reviewer's own configuration. The overrides also stay local to the session and create no new version of the coordinator.